Stopwatch code surrounds every Claude call in a museum audio-guide backend written in Java. Someone added start and end timestamps by hand, wrote them to a log file, and now pastes the numbers into a spreadsheet, while the rest of the museum's services already report to a shared monitoring dashboard.

The Anthropic Java SDK can replace those timers through OpenTelemetry tracing. In tracing terms, a span is the record of one operation, and a tracer provider is the component an application registers to produce spans. Once the application has registered an OpenTelemetry tracer provider, the SDK emits one span for each request it sends to the Claude API. Registration is the condition, and it is the application's job. Anthropic's guide "Set up OpenTelemetry with the Anthropic SDK" explains how to deliver those spans to an observability platform such as the museum's dashboard.